**Picking the right check for a Claude Tag configuration problem**

Configuration problems in Claude Tag tend to raise one of two questions. If the question is "what is set in this Slack channel, and where does each value come from?", read what applies in the channel. If the question is "which settings did that edit touch?", look at the Claude Tag Activity Feed events. Only Claude Enterprise organizations can use the Claude Tag API, and it is currently a beta.